**Q: My Seedance 2.0 R2V clip came back with background music I never asked for. How do I stop that, and should I list the room sounds I do want?**

According to the QuickDesign skill, Seedance 2.0 Reference-to-Video layers a music track under the voiceover by default whenever the prompt contains quoted speech. The fix is one line in the prompt: `No music score.` As for the room sounds, leave them out. The skill advises against enumerating the ambient sounds you want to keep, because over-prescribing makes the audio feel scripted. Its prompt skeleton pairs the music line with the caption line, giving `No music score. No subtitles or on-screen text.`